**Right now my PDF form-filling Agent Skill goes straight from analyzing the form to writing values into it. Where would a check fit?**

It fits between those two steps. Add an intermediate plan file named `changes.json`, and have a script validate that file before any changes are applied to the PDF. The Skill's workflow then has five stages:

1. Analyze
2. Create the plan file (`changes.json`)
3. Validate the plan
4. Execute
5. Verify

Stages 2 and 3 are the additions. They give the Skill a verifiable intermediate output, meaning something a script can inspect while the form is still unchanged. This arrangement is the "plan-validate-execute" pattern applied to form filling, and stage 5 still verifies the work after execution.